**How to run your first analytics chat session in Claude (Enterprise plan)**

Analytics chat lets people with access to the analytics dashboard on Claude's Enterprise plan ask about their organization's usage in plain language.

**1. Open the tab.** Sign in to your Claude account, click your name in the lower-left corner, and select "Analytics." Then click the "Analytics Chat" tab.

**2. Pick a suggested prompt or type a question.** The chips below the input box show common starting points, and choosing one is the quickest way to learn what the feature covers. Whichever way you ask, Claude finds the closest supported query and runs it on your organization's pre-aggregated usage data.

**3. Read the result.** A chart, table, or stat card appears in the conversation along with a brief written summary of the key trend or numbers. You can expand the result, drill into it, or export it.

**4. Set the date range if you need to.** A question that names no dates covers the last 30 days. To change the window, write the range into the question: "show me daily spend since January 1." Phrases such as "for March" and "year to date" also work.

**5. Follow up in the same conversation.** Claude keeps context in analytics chat, so you do not have to start over. There are three common moves:

- Refine the result: "what about just last week?"
- Drill in: "break that down by product"
- Pivot to a related metric.

After any chart, a message such as "show me just Claude Code" refines the result in place.